**Getting account deletions recorded again for an unverified domain**

An admin who notices that account deletions and sign-outs are no longer recorded for members at one email domain can have them recorded by verifying that domain for the parent organization. The possible effect on SSO is worth checking first, since domain verification can affect it. This requirement dates from November 13, 2026, when the Compliance API Activity Feed limited activities that belong to a member's account to members on verified domains.